**Aren't "caching" and "context retention" two names for the same thing in a Claude support chat service? Both sound like "store stuff."**

They solve different problems, and they are listed as separate characteristics of the HTTP service you wrap around a Claude support chatbot. Caching is about efficiency: implementing it can improve response times and reduce unnecessary API calls. Context retention is about continuity: it maintains the conversation's context when a user leaves the chat and comes back later.

Take a car insurance customer who asks for a quote, browses to another page and then returns. Context retention is what lets that conversation carry on. Fewer needless calls and quicker replies would be the caching layer's contribution.